**Q: We're building a meeting bot, not an app with human users. Is quality monitoring in the Zoom Windows Meeting SDK still relevant to us? I've heard bots are one of the intended uses.**

You heard right. The service-quality guide in the Zoom plugin for Claude names bot health monitoring as a use case: ensuring that a bot has a stable connection before processing. It is one of five on the guide's list. The others are user notifications, which alert people when their connection quality drops; adaptive quality, which automatically lowers video resolution when quality is poor; debugging, which logs quality metrics for troubleshooting; and analytics, which tracks meeting quality metrics for analysis.